**`Permission prompt tool returned an invalid result` in Claude Code**

```text
Permission prompt tool returned an invalid result. Expected a single text block param with type="text" and a string text value.
```

This error means the tool you passed to `--permission-prompt-tool` returned an answer that Claude Code couldn't read. The tool call waiting on that answer didn't run, even if the answer allowed it. The fix lies in the prompt tool's output, which must be one text block with no `structuredContent`.